**`tool_runner` sits under `client.beta.messages` (Anthropic Python SDK)**

`tool_runner` is the Python method that runs Claude's tool-use loop automatically. Its path goes through the `beta` namespace instead of `client.messages`. Chaining `.until_done()` returns the final message, whose answer is held in the `content` blocks of type `"text"`. Below, the two tools are functions decorated with `@beta_tool`.

```python
final_message = client.beta.messages.tool_runner(
    model="claude-opus-5-6",
    max_tokens=1024,
    tools=[create_calendar_event, list_calendar_events],
    messages=[{"role": "user", "content": "What is on March 30, 2026?"}],
).until_done()

for block in final_message.content:
    if block.type == "text":
        print(block.text)
```